**I'm writing a memo in Word from numbers in a workbook, a slide deck, and some emails. Do I need a separate Claude chat in each app?**

One conversation can cover all of them. Claude for Word shares context with Claude for Excel, PowerPoint, and Outlook, so a single conversation can span your open document, workbook, deck, and inbox.

Shared context doesn't extend to Instructions, the persistent preferences you enter under Settings in the add-in sidebar. Those set in Word apply only to Word and are separate from the ones set in Excel or PowerPoint. Claude for Word, the add-in that brings Claude into Microsoft Word, is generally available to Pro, Max, Team, and Enterprise plans.